A developer runs a chat widget for a furniture store and wants replies without the model reasoning first. Her router spreads traffic over Claude Sonnet 5.5, Claude Haiku 5.5 and Claude Opus 5, and she hoped one shared setting would cover them.

On the Claude API, the setting that turns off thinking depends on the model. Claude Haiku 5.5 and Claude Opus 5 take `disabled`:

```json
{"thinking": {"type": "disabled"}}
```

Claude Sonnet 5.5 takes `between_tools` in its place:

```json
{"thinking": {"type": "between_tools"}}
```

All three models permit thinking off only when the effort level, `output_config.effort`, is `high` or lower. Her router therefore picks the `thinking` value per model and keeps effort at or below `high`. An `xhigh` or `max` effort with thinking off returns a 400 `invalid_request_error` on these models.